To avoid overwhelming a user who wants a new Claude Code skill, Claude should keep the number of questions in any one message down, open with the most important ones, and follow up later where needed. Useful topics are the functionality to support, examples of use, and triggering, as in "What would a user say that should trigger this skill?" This advice belongs to the example-gathering step of the skill-development skill, one of the skills in the plugin-dev plugin in anthropics/claude-plugins-official.